`WRONG_MEETING_PASSWORD`, `MEETING_NOT_START` and `INVALID_PARAMETERS` are the three `error.reason` values that the Zoom plugin's Component View skill handles when `client.join()` fails in Zoom Meeting SDK Web Component View. They mean an incorrect password, a meeting that has not started, and invalid join parameters. Any other code falls to a default case that logs `error.message`.

```javascript
switch (error.reason) {
  case 'WRONG_MEETING_PASSWORD':
    console.error('Incorrect password');
    break;
  case 'MEETING_NOT_START':
    console.error('Meeting has not started');
    break;
  case 'INVALID_PARAMETERS':
    console.error('Invalid join parameters');
    break;
  default:
    console.error('Join failed:', error.message);
}
```